To change one delegation setting, a recruiting platform's deploy script rebuilds and resends an agent's entire team configuration, for fear that anything left out will be erased. In Claude Managed Agents (beta), that workaround is unnecessary when the type stays the same. An agent's delegation and dynamic workflow settings live in its `multiagent` block. If the agent already has the `multiagent_20261001` type and an `agents.update()` sends that type again, the update is merged into the stored block level by level. A key that is omitted keeps its stored value. Every object sent, nested ones included, needs its `type`:

```json
{"multiagent": {"type": "multiagent_20261001",
                "workflows": {"type": "enabled"}}}
```

If `workflows` was already `enabled`, this changes nothing, and its stored keys survive. A member sent with a `type` other than the stored one is replaced whole instead.